The quality checklist of the initiating-coverage skill in Anthropic's anthropics/financial-services repository sets a text color convention for the Excel financial model that goes with an initiation report. Hardcoded inputs appear in blue, formulas in black, and links to other sheets in green. Under the same formatting heading, the checklist also asks for professional formatting with borders and shading, plus clear section headers and labels.